**Does the Anthropic PHP SDK decide on retries purely from the HTTP status? And how long does it pause between tries?**

The status isn't always what decides. If a Claude API response carries an `x-should-retry` header, whose value is `true` or `false`, the SDK follows that header instead of the status code. A 5xx response is normally retried, for example, but with `x-should-retry: false` the header wins.

The pause is governed separately. Between attempts, the SDK waits for as long as the `retry-after` header says. Otherwise it uses a short exponential backoff, in which the delay grows from one attempt to the next.